**ID lookups and kept lists for risky tools**

ID lookups and application-kept lists are the two ways to supply a risky step's values when using async tools on the Claude Messages API, the feature that lets Claude work on while a slow call runs. With a lookup, the tool accepts an ID and the code finds the payee, address or URL in its own records. With a list, the code compares the value against entries that the application maintains. A value of this kind is never used directly from Claude's call.